**A curl command for deleting a Message Batch**

*I don't want to write a whole program for this. Could someone give me a curl command I can paste into a terminal to delete one finished batch on the Claude API?*

Set `MESSAGE_BATCH_ID` to the batch's ID and `ANTHROPIC_API_KEY` to your API key, then run:

```bash
curl https://api.anthropic.com/v1/messages/batches/$MESSAGE_BATCH_ID \
    -X DELETE \
    -H 'anthropic-version: 2026-10-21' \
    -H "Authorization: Bearer $ANTHROPIC_API_KEY"
```

The `-X DELETE` flag sets the method, the batch ID goes at the end of the URL, and the key travels as a bearer token in the `Authorization` header. Success returns HTTP 200 with `type` set to `"message_batch_deleted"`. This works for a Message Batch that has finished processing; one still in progress must be canceled first.